**On-demand runners behind the self-hosted Agent Proxy**

On-demand runners are the kind of runner to use behind Claude Code's self-hosted Agent Proxy (public beta). An orchestrator starts them, and each one should start on a different host from that orchestrator, so that the environment secret stays off the runners. Before you plan this, check whether your runners need to register directly. One case that needs direct registration is a wrapper script that runs `decode-token`.